Because nobody wanted to manage nodes, a language-learning app chose Google Kubernetes Engine (GKE) Autopilot for its exercise-generating agent. The developer is now writing `cma-values.yaml` for `cma-sandboxes`, Anthropic's Helm chart that gives each Claude Managed Agents (beta) session a pod, and is unsure about DNS.

Autopilot clusters use Cloud DNS. Any GKE cluster on Cloud DNS, with or without NodeLocal DNSCache, needs this top-level setting:

```yaml
gke: {dns: cloudDns}
```

A Standard cluster takes two checks. The **DNS provider** field on the cluster's page in the Google Cloud console shows whether it uses Cloud DNS or kube-dns. For kube-dns, run `kubectl -n kube-system get pods`: `node-local-dns` pods in the list mean the cache is running, and the file then needs `gke: {dns: nodeLocalCache, kubeDnsUpstreamIP: <address>}`. A kube-dns cluster without the cache needs no `gke` setting.